A contractor adding Claude account login to a dental-lab order tracker has started a constants file, pasting in addresses and supported options one at a time from a colleague's notes. Nobody can confirm that the notes are current.

Signing in with Claude publishes these values in a discovery document, which the app can read directly:

```text
https://identity.anthropic.com/users/.well-known/openid-configuration
```

It includes fields such as `issuer`, `authorization_endpoint`, `token_endpoint`, `jwks_uri`, and `scopes_supported`, which covers most of what the constants file was collecting.

The document might not list every endpoint that an app needs. For a missing one, use the endpoint URLs in Anthropic's OAuth endpoints and parameters reference, which holds what sign-in shares with Linked billing. The feature is a Beta Service, and its endpoints, parameters, and behavior can change during the beta.